# Worked example: from 24 skills to one activation

A developer's agent supports Agent Skills and discovers 24 skills at session start. It now builds the catalog, the list that tells the model what is available.

**Filtering.** The user has disabled one skill in settings, the permission system denies a second, and a third carries a `disable-model-invocation` flag, opting out of model-driven activation. The agent hides all three. Listing them and refusing later would let the model waste turns on skills that it can't load. That leaves 21.

**Cost.** Each entry adds roughly 50-100 tokens, so 21 entries come to about 1,050 to 2,100 tokens.

**Format.** The agent emits XML with one `<skill>` element per skill. Two of the entries:

```xml
<available_skills>
  <skill>
    <name>pdf-processing</name>
    <description>Extract PDF text, fill forms, merge files. Use when handling PDFs.</description>
    <location>/home/user/.agents/skills/pdf-processing/SKILL.md</location>
  </skill>
  <skill>
    <name>data-analysis</name>
    <description>Analyze datasets, generate charts, and create summary reports.</description>
    <location>/home/user/project/.agents/skills/data-analysis/SKILL.md</location>
  </skill>
</available_skills>
```

**Activation.** The user asks to merge two PDF files. Like most implementations, this agent runs no keyword detection or trigger matching in the harness (the program around the model). It leaves the choice to the model's judgment: the model reads the catalog, decides whether `pdf-processing` is relevant, and loads it if so. Loading delivers the skill's full instructions into the conversation context. This is tier 2 of progressive disclosure, the staged loading strategy whose first tier is the catalog. A user can also select a skill, with the same result.